**Passing session labels and IDs to the `spawn-runner` hook**

Getting a session label to a self-hosted runner's `spawn-runner` hook involves two flags from Claude Code 2.1.328. The label is put on the session with an option of `claude --environment`:

```
--metadata key=value
```

Chosen labels are then handed to the hook through `--hook-label`, an option of `claude self-hosted-runner orchestrator`. As of that version, the session and three of its hooks (`spawn-runner`, `checkout` and `post-session`) also have two variables set: `CLAUDE_CODE_REMOTE_SESSION_UUID` and `CLAUDE_RUNNER_SESSION_UUID`.